**`thread` can't be part of a brand-new channel's setup**

`thread` is the Claude Tag reply mode in which Claude starts a session in a thread under each new top-level message from a workspace member, though some messages start none. The mode is never available in a Slack channel where Claude hasn't been used. Setting the channel up doesn't count as use, so a request that sets up a fresh channel can't give it this value:

```json
"reply_mode": {"type": "thread"}
```

The Claude Tag API is in beta and available only to Claude Enterprise organizations.